A developer of a WordPress plugin repair service pairs Claude Sonnet 5.5 with a stronger model that it can ask for help. After a day of coding jobs, the logs show no requests for help, and he starts hunting for a wiring bug.

The setup he uses is the advisor tool on Claude Platform: an executor model does the work and can consult an advisor model. Zero consults match what Anthropic measured. In a check on 20 SWE-bench Pro coding problems, one attempt each, with a Claude Opus 5.5 advisor, Claude Sonnet 5.5 at its default `high` effort never consulted the advisor. That held with and without the system prompt for coding tasks suggested in the advisor tool documentation.

Silence alone doesn't prove a bug, and the suggested prompt didn't change the count at `high`. He should measure the consult rate on his own jobs before counting on the advisor.